**Two coworkers, two versions of the same refusal**

At a logistics firm, the IT lead and a dispatcher both mention Claude in the same Slack channel and compare screenshots. Both replies open with "Claude is disabled in this channel." The IT lead, a Slack workspace admin, then reads "Your admin can re-enable it here." The dispatcher sees different wording and a different link, and suspects a separate problem.

The cause is the same. Claude Tag fixes only the first sentence of this reply. A sender who isn't a Slack workspace admin is told to ask their Claude workspace owner to re-enable it, and the link goes to the Claude Tag product page instead of admin settings. When sorting such reports, a help desk should match on the opening sentence, "Claude is disabled in this channel.", and pass the request to an Owner or a Claude Tag admin.